**Q: I'm worried that adding more pipelines to my Claude app means breaking the old ones and paying to run all of them on every request. True?**

Neither follows in a routing workflow, where a router categorizes the input and forwards it to exactly one specialized pipeline.

The design is scalable because new categories are easy to add without affecting existing ones. If your video script tool handles Educational and Entertainment content today, you can add Reviews with its own prompt and leave the other two pipelines as they are.

It is also cost-efficient, since only the processing that is actually needed gets run. A request classified as Reviews runs the reviews pipeline, and the pipelines for the other categories don't run for it.